A release engineer has notes from an earlier round of analysis showing where a service checks logins. He asks whether the next round can simply trust those notes.

Step 1 of the Configuration Interaction Audit, stage 3 of the attack-surface-analysis skill in the Claude Security plugin for Claude Code, says they must be checked first. Claude records the pin that its starting instructions give, and every claim is relative to that pin. When a handoff from stage 2 exists, Claude compares the handoff's pin with its own before using anything else in it.

The handoff's authentication boundary locations and recorded enforcement points then seed the inventory of security enforcement points built in step 2. Each must be verified against the code before use, because they are "leads, never substitutes for the inventory."